To mark a compliance gap as resolved in Anthropic's regulatory-legal plugin, a user runs `/regulatory-legal:gaps --close` with the gap's ID, such as `GAP-001`, and supplies a Resolution note describing what was done, for example `Resolution: "Policy updated v2.3, approved [date]"`. The tracker then shows the status as closed and stores both the resolution and the close date. Non-lawyer users must first confirm attorney review with an explicit yes. This is Mode 3, "Close a gap," of the gap-surfacer skill in the claude-for-legal GitHub repository.